Viktor, a solutions architect, is drawing a diagram for a lunch talk and is confused because the word "server" shows up twice in the project he is presenting. He cannot tell whether the two are the same box or where the client goes.

The project is the CLI chatbot from the Claude Academy course "Claude with Amazon Bedrock", which teaches the Model Context Protocol (MCP). Its architecture has two distinct boxes. The first is the application's own server, which contains the MCP client, the component handling user interaction and the chat interface. The second is a separate MCP server, whose tools read and update the documents. The MCP client and the MCP server communicate in both directions, so Viktor draws a two-way arrow between them.

He adds one caveat: both components share a codebase purely for educational purposes, and real-world projects typically implement only one.